**What are the HubSpot IDs for attaching line items and quotes to a deal, and for attaching things like calls or notes to a contact?**

These are built-in association type IDs, and each one applies to a single direction. The HubSpot plugin's API reference in anthropics/claude-tag-plugins lists deal → line_item as 19, line_item → deal as 20, quote → deal as 64 and deal → quote as 63.

Calls, emails, meetings, notes and tasks are known as engagements. Their IDs toward a contact are call → contact 194, email → contact 198, meeting → contact 200, note → contact 202 and task → contact 204.

When in doubt, confirm the IDs live from `GET /crm/v4/associations/{from}/{to}/labels`, because a stale or misremembered ID silently links the wrong records.